`AWS_REGION` and `ANTHROPIC_AWS_WORKSPACE_ID` are the two values a user sets to work with the `ant` CLI on Claude Platform on AWS, for instance before syncing Claude Managed Agents files with `ant apply`. Setting them takes the place of running `ant auth login`. They apply to the AWS platform. Claude Models on Google Cloud (Anthropic managed) also skips `ant auth login`, but it requires the latest `ant` and follows setup steps of its own.